A volunteer who runs a community choir wants a small program to create rehearsal calls automatically. She has never paid for Zoom and assumes programming access is closed to her.

It is open. The Zoom plugin's `build-zoom-rest-api-app` skill, published in anthropics/knowledge-work-plugins, states that the Free tier has API access, with lower rate limits. The skill names four prerequisites for using the Zoom REST API:

1. A Zoom account, for which Free is enough subject to those lower limits.
2. An app registered on the Zoom App Marketplace at https://marketplace.zoom.us/.
3. OAuth credentials, either Server-to-Server OAuth or User OAuth.
4. The appropriate scopes, meaning the permissions granted to the app, for the endpoints it will call.

For implementing the complete OAuth flow, the skill refers readers to the separate `zoom-oauth` skill.